**Create Plugin Version**

Create Plugin Version adds a version to an organization-owned Plugin in the Claude platform's beta organization Plugins API. The caller uploads the new version's files:

```
POST /v1/organizations/plugins/{plugin_id}/versions
```

The uploaded version becomes the one served to members, with one exception. If the Plugin's served version has been pinned, which is what the Update Plugin endpoint does, the new version is stored and what members are served stays the same.